A backend developer at a sporting goods marketplace notices two problems: search responses are bulky, and when a stock lookup fails, the assistant gets only a status number. Both are addressed in Anthropic's "A guide to the anatomy of effective commerce agents," published September 2, 2026, under one principle: tool results are context.

A tool should return the fields the model reasons with and drop the rest. The guide names image URLs on every search row as the usual offender. Where needed, the developer reshapes the raw response inside the tool, and appends a next step when the data doesn't make it obvious. Errors are where this matters especially, because the model benefits from instructions instead of error codes. In place of a generic 403, the tool can return "Include a product ID when querying availability."